A game studio's agent drafts launch notes from an unannounced title's design documents and looks things up online. The studio does not want the title's name in a search query, and assumed that limiting searches to a few trusted sites would prevent it.

It will not. In Claude Managed Agents (beta), `allowed_domains` on `web_search` limits which sites results come from, not what the query contains, and the query still reaches the search provider. The control that fits is the tool's `permission_policy`. Set `always_ask`, which holds each call for approval, when the agent handles data that should not be sent in a search query. Otherwise `always_allow` is the recommendation for `web_search`.

For `web_fetch`, which opens pages, the recommended policy is `auto`, where the server evaluates each call. The reason is that a fetched URL can carry data to the site it points to.